Priya maintains an internal chat tool for a publishing team. Her editors keep a shared text file of favorite instructions and paste them in by hand, swapping the file name each time. She wants the tool to show which ready-made instructions exist and to fill in the blanks itself.

Model Context Protocol (MCP) prompts fit this need. A prompt is a set of user and assistant messages defined on an MCP server. Once Priya implements prompt functionality in her MCP client, the client can do two things: list every prompt the server offers, and retrieve one specific prompt with its variables already filled in. In a Python client, this takes two methods, `list_prompts` for discovery and `get_prompt` for retrieval with arguments.